**Allow self-hosted environments** is the admin toggle that turns on self-hosted environments in Claude Code. A self-hosted environment lets an organization run Claude Code cloud sessions on its own infrastructure. The toggle sits on the **Cloud environments** admin page at claude.ai/admin-settings/cloud-environments, and the person who switches it on is an Owner. The feature is in public beta and is offered on Team and Enterprise plans.